Two developers at a home-repair startup disagree about their mobile stack. One knows React Native, the other prefers Flutter, and the app must let a customer show a leaking pipe to a plumber over live video. They want to compare how each option handles video before deciding.

The Zoom plugin for Claude covers both in its `build-zoom-video-sdk-app` skill, a reference for Zoom Video SDK custom sessions. It calls the React Native Video SDK a mobile wrapper with a helper/event architecture, and the Flutter Video SDK a mobile wrapper with an event-driven architecture.

Both guides come with an example of the tokenized session join flow, so the pair can read the same step side by side: `react-native/examples/session-join-pattern.md` and `flutter/examples/session-join-pattern.md`. The wider documentation for each platform starts at `react-native/SKILL.md` and `flutter/SKILL.md`.